**Getting a Skill's document onto your machine**

After Claude finishes a presentation with an Agent Skill (specialized expertise enabled in a Messages API request), the result exists as a saved file in the code execution container. Bringing it to local disk takes two steps. First, look through the Messages API response for the reference to the generated file and pull out its file ID. Second, request the file by that ID and save what comes back. The service that handles this download is the Files API, reached in the Python SDK through `client.files.download`.